A product manager at a fitness company is sketching features for a live class app built on the Zoom Video SDK for Windows. She asks her engineer what the app could do if it fed its own sound into a session in place of a physical mic.

The Send Raw Audio example in the Zoom plugin, part of Anthropic's knowledge-work-plugins repository, lists four use cases for injecting custom audio into a session:

- a virtual microphone with custom content
- text-to-speech output
- pre-recorded audio playback
- an audio effects/processing pipeline

For her app, a recorded warm-up track falls under pre-recorded playback, and spoken countdowns produced from text fall under text-to-speech output. All four uses rest on the same mechanism: the app supplies PCM audio through a virtual microphone, and participants hear it.